**`claude-opus-5-5` as the blocked model in a Claude Code example**

To show how an admin blocks a specific model in Claude Code, Anthropic's changelog picked `claude-opus-5-5` as the sample. The picture displays a settings file with the blocking setting highlighted. That setting is `deniedModels`, which applies even to models permitted by the `availableModels` list, and the file in which it appears is `managed-settings.json`.